Spotify Ads API is a plugin listed in the Claude plugin marketplace at claude.com/marketplace/plugins/spotify-ads-api. According to its listing, it manages Spotify ad campaigns, audiences, measurement, account access, assets and reporting, using natural language and OAuth. All of this work happens through conversation: a user can create campaigns, ad sets and ads, pull reports, and handle OAuth by describing what they want.